**Q: While streaming a browser use response I saw the entire `input` for `navigate` show up in one event. Fluke, or can I count on it? And does that mean it's ready to run?**

You can count on it. When you stream a response that uses Claude's browser use tool (`browser_toolset_20260801`), each member tool's `input` is delivered as one complete `input_json_delta`, not in pieces.

Hold off on running it, though. Wait until the turn finishes, then execute its calls. A turn may contain several member calls, known as a batch action, so collect all the `tool_use` blocks, run them in the order they appear, and return one `tool_result` for each.